**Anchors and other inputs compared: the claude-for-manufacturing consolidated dataset**

The tabs of the claude-for-manufacturing plugin's consolidated dataset fall into two groups. The five anchors are identified by a key, and the join hangs off them. The remaining inputs are separate entities that connect through join keys and are never merged onto an anchor's tab. Grain means what one row represents.

| Anchor | Grain | Key | Fields |
|---|---|---|---|
| `parts` | Part | Part number | Description, standard cost, UOM |
| `production_work_orders` | Work order | Production work order number | Part, qty ordered, due date, status and later additions |
| `sales_orders` | Sales order line | Sales order number | Customer, part, qty, promised date, price |
| `lots` | Lot or batch | Lot number | Identity stamped on a quantity of material |
| `assets` | Machine | Asset ID | Location |

| Other input | Grain | Joins on |
|---|---|---|
| `inventory` | Part per location | Part |
| `purchase_orders` | PO line | Part, supplier ID |
| `production_output` | Work order per shift per production day | Production work order, part |
| `downtime_events` | Stoppage | Asset |
| `inspection_results` | Measurement | Lot or production work order |
| `maintenance_work_orders` | Maintenance ticket | Asset |
| `plan` | Part per date | Part |
| `ncrs` | NCR | Production work order, part, lot |

Supplier has no anchor tab and appears as a join key on `purchase_orders`. Two grains deserve attention. A single on-hand total stored on `parts` cannot replace `inventory`, because containment depends on the location. On `production_output`, which records qty good, qty scrap, shift and production day, two rows at the same grain are a duplicate key (mismatch class 8), while one work order appearing on another shift is not.